**Reading session token claims from a wrapper script**

A script on a Claude Code self-hosted runner sometimes needs to know what the session JWT says, such as who created the session. Claude Code includes a command for this in self-hosted environments, a public beta for Team and Enterprise plans. It prefers a token passed as an argument, falls back to `CLAUDE_CODE_SESSION_ACCESS_TOKEN`, and uses stdin last. One condition applies: behind a self-hosted Agent Proxy, the runner has to register directly for the command to work. The command is `self-hosted-runner decode-token`.